The **Subject prefix** in Claude Tag's federated agent access is the string that an agent's subject must begin with before an admin adds it to a rule. It contains the organization's ID and has this form:

```
wimse://identity.anthropic.com/org/<your organization ID>/agent/
```

An admin checks a subject against it before adding that subject to a trust policy, attribute condition, IAM grant, VPC Service Controls rule, gateway, or authorization server. A subject that fails the check must not be added.